**The Brave (AppleScript) extension for Claude is an official Brave Software product, right? It has their browser's name on it.**

No. The name refers to the browser it controls, and the extension has no official tie to the company. Its listing in the Claude marketplace on claude.com carries an explicit disclaimer: "This extension is not affiliated with or endorsed by Brave Software, Inc." The extension does rely on Brave's AppleScript API to let Claude control Brave Browser tabs, windows and navigation. According to the listing, though, Brave Software, Inc. is neither affiliated with the extension nor an endorser of it.